A developer at a bicycle distributor, Jonas, has budgeted weeks for a connector so that an agent can answer questions from his parts catalog in MongoDB. The fraud-review example he found looks unrelated to spare parts.

The Claude Cookbook example for Claude Managed Agents transfers directly, because its integration surface is a few lines of `pymongo` behind a custom tool. A custom tool is one that the agent calls and the application executes. Swapping the collection and the tools grounds a different agent in MongoDB with the same shape.

In Python, a handler takes the tool's input and returns a result, and the application looks it up by tool name. The names below are Jonas's own, and `db` is his `pymongo` database.

```python
def lookup_part(tool_input):
    return db["parts"].find_one({"part_id": tool_input["part_id"]}, {"_id": 0})

HANDLERS = {"lookup_part": lookup_part}
```

His application posts each result back to the session as a `user.custom_tool_result` event.